**It works on my laptop and nowhere else**

A game studio's build programmer shared a Claude Code plugin with teammates, and its commands broke on every machine but his. The commands pointed to files through a folder path typed out from his own computer. The command-development skill in the plugin-dev plugin (anthropics/claude-plugins-official) recommends `${CLAUDE_PLUGIN_ROOT}`, an environment variable available to plugin commands that resolves to the plugin's absolute path.

The skill gives four reasons for using it. It works across all installations, it is portable between systems, no hardcoded paths are needed, and it is essential for multi-file plugins. His plugin bundles scripts and reference documents, which puts it in that last category. The fix is to replace each typed-out folder prefix with the variable and keep the remainder of the path:

```markdown
!`bash ${CLAUDE_PLUGIN_ROOT}/scripts/script.sh`

@${CLAUDE_PLUGIN_ROOT}/docs/reference.md
```